Very long batch outputs are not limited to one Claude model. A pipeline that needs up to 300k output tokens can choose among Claude Haiku 5.5, Claude Sonnet 4.6, Claude Sonnet 5, Claude Sonnet 5.5, Claude Opus 4.6, Claude Opus 4.7, Claude Opus 4.8, Claude Opus 5 and Claude Opus 5.5. With any of these, the capability is in beta, applies to the Message Batches API, and is enabled by the header `output-300k-2026-03-24`.